Midway through updating a backend that schedules Zoom meetings, a contractor searches the codebase for the line that produces the access token and asks what should take its place.

The JWT migration example in the authentication guide of the partner-built Zoom plugin, from Anthropic's knowledge-work-plugins repository, shows the swap. The old line signed a token locally with `jwt.sign(payload, apiSecret)`, the pattern of deprecated JWT apps. The new line fetches a Server-to-Server OAuth token with `await getServerToServerToken()`.

```javascript
// OLD (JWT - Deprecated)
const token = jwt.sign(payload, apiSecret);

// NEW (Server-to-Server OAuth)
const token = await getServerToServerToken();
```

The new call is awaited, since the token now comes from Zoom's OAuth token endpoint, `https://zoom.us/oauth/token`. The guide obtains such tokens with a POST carrying `grant_type=account_credentials` and the account ID, authorized with the base64-encoded client ID and secret.